A pool company told to push hard in Q4 because industry benchmarks call it peak retail is getting bad advice, since pool companies peak May–August. Tax prep is another exception, with its high point in March. A November retail peak holds for many businesses and misses others, so the assumed season always needs confirming with the owner, for example: "Do your sales match May–August peak?" These examples and the rule to always ask come from the content-strategy skill that Anthropic ships in its Small Business plugin for Claude.